**Thinking summaries are for reading, token totals are for cost**

A thinking summary is the text in a thinking block when a Claude API request sets `thinking={"type": "adaptive", "display": "summarized"}`. It lets a developer follow Claude's reasoning, and it reveals nothing about what the thinking cost. Cost comes from usage. Since one turn of a tool-using agent can span several requests, the developer adds up `output_tokens` and `thinking_tokens` (under `output_tokens_details`) across every request in that turn.